A maintenance supervisor handles repair jobs all day: opening new ones, finding old ones and closing finished ones. Before his team connects Claude to their Yardi system, he wants the exact list of tools that come with the connection.

The Claude marketplace listing for the Yardi Virtuoso plugin shows five tools:

```
rfm_connectai_create_work_order
rfm_connectai_search_work_orders
rfm_workorder_mark_work_order_as_complete
vn_mcpframework_get_autocomplete
vn_mcpframework_list_autocomplete_types
```

Three of the five names begin with `rfm_` and refer to work orders, the records of jobs to be done. Going by those names, they line up with his routine of creating a work order, searching work orders and marking one as complete. The other two Yardi Virtuoso tools begin with `vn_mcpframework_` and refer to autocomplete: one name mentions getting an autocomplete, and the other mentions listing autocomplete types.